**Get Deployment on Google Cloud (Anthropic managed)**

Get Deployment on Google Cloud (Anthropic managed) returns one Claude Managed Agents deployment, the beta's configured instance of an agent. The host is `claude.googleapis.com`. The Google Cloud project and the workspace ID both go in the URL path, ahead of `/invoke/v1/deployments/`, and the bearer token comes from gcloud:

```bash
curl https://claude.googleapis.com/v1/projects/$ANTHROPIC_GOOGLE_CLOUD_PROJECT/locations/global/workspaces/$ANTHROPIC_GOOGLE_CLOUD_WORKSPACE_ID/invoke/v1/deployments/$DEPLOYMENT_ID \
    -H 'anthropic-version: 2026-10-21' \
    -H 'anthropic-beta: managed-agents-2026-04-01' \
    -H "Authorization: Bearer $(gcloud auth application-default print-access-token)"
```